**Locating the computer behind a Claude Desktop policy failure**

Tracking down the machine where Claude Code managed settings left out a Claude Desktop policy limit starts with a person, because the collector record doesn't say which device sent it. The record's user attribution attributes reveal who was using Claude Desktop, and that user can be asked about the computer. The record in question is the `desktop_local_policy_check_failed` event, received under the `service.name` value `claude-desktop`.